"Claude in Production: Executive Briefings," Anthropic's webinar series of live briefings for technology and security leaders, requires only one registration. After a person registers once, Anthropic sends the details for every session in the series. Anthropic also sends the recording if the registrant cannot join live.